Strict tool use, which makes Claude's tool inputs follow a JSON Schema, is available on every Claude model through the Messages API. The applicable endpoint is `/v1/messages`. This Python SDK request uses it with `claude-opus-5-6`:

```python
client = anthropic.Anthropic()

response = client.messages.create(
    model="claude-opus-5-6",
    max_tokens=1024,
    messages=[{"role": "user", "content": "Search for flights to Tokyo"}],
    tools=[
        {
            "name": "search_flights",
            "strict": True,
            "input_schema": {
                "type": "object",
                "properties": {"destination": {"type": "string"}},
                "required": ["destination"],
                "additionalProperties": False,
            },
        }
    ],
)
```

The `"strict": True` key on the tool definition enables the feature.